**Wrote a cleanup job that deletes all old invites in our Claude Enterprise org. Most of the deletes come back 400. What am I missing?**

Only `pending` invites can be withdrawn. The Admin API's `DELETE /v1/organizations/invites/{invite_id}` takes back a pending invite and deactivates the link in its invitation email; it needs the `write:members` scope. An `expired` invite returns 400, and so does an `accepted` one. For someone who has already accepted, remove the member instead. Have your Python job skip the other states:

```python
client = anthropic.Anthropic()

for invite in client.organization.invites.list(limit=20):
    if invite.status == "pending":
        client.organization.invites.delete(invite.id)
```

As written, that loop withdraws every pending invite it sees, so add your own age check.